**Q: How far back does the read/write classification of connector calls go? Same start date for every product?**

The start date differs by surface, and classification is forward-only. In the Claude API's Get Connector Usage endpoint (`GET /v1/organizations/analytics/connectors`), the fields `read_call_count`, `write_call_count` and `unclassified_call_count` cover:

| Surface | Classified from |
|---|---|
| Claude in Office | 2026-05-29 |
| Claude Code | 2026-05-30 |
| claude.ai | 2026-06-01 |
| Cowork | 2026-06-02 |

Cowork has one exception: calls from Cowork clients that predate annotation forwarding land in `unclassified_call_count`. For any day before 2026-05-29, all three fields are null. The endpoint is available to Claude Enterprise organizations and requires an API key with the `read:analytics` scope.